**I added `concurrency: ant-apply` to our GitHub Actions job. Does that fully cover back-to-back merges?**

It covers half. The `concurrency` setting makes applies run one at a time, which you need because the built-in guard in `ant apply` is narrow: it stops a second run only when the same user runs both, on the same machine, with the same lockfile.

The other half is what the queued run checks out. It should start from the tip of `main`, which by then includes the previous run's commit of `claude-lock.json`, the lockfile holding the IDs of your Claude API resources. Set `ref` on the checkout step:

```yaml
jobs:
  apply:
    concurrency: ant-apply
    steps:
      - uses: actions/checkout@v5
        with:
          ref: main
```